A 400 error comes back from Claude Managed Agents (beta) when a request turns off `subagents.inline_agents` (subagents that the agent defines itself) and lists no agents. A developer can run into this while moving an agent with an advisor model and no subagents to the `multiagent_20261001` type and trying to prevent delegation. The working approach is one level higher in the `multiagent` block: give `subagents` itself the value `{"type": "disabled"}`.